**Worked example: rejoining a Managed Agents session from Ruby**

A Ruby worker is following a Claude Managed Agents session when its connection drops. The session id is still available as `session.id`. The worker needs to pick up new events without handling old ones a second time.

```ruby
require "set"

stream = client.beta.sessions.events.stream_events(session.id)

seen_event_ids = Set.new
client.beta.sessions.events.list(session.id).auto_paging_each { |past| seen_event_ids << past.id }

stream.each do |event|
  next if seen_event_ids.include?(event.id)
  seen_event_ids << event.id
  case event.type
  in :"agent.message"
    event.content.each { |block| print block.text }
  in :"session.status_idle"
    break unless event.stop_reason.type == :requires_action
  else
    # ignore other event types
  end
end
```

The first call opens the SSE stream, which begins buffering. Next, `list` with `auto_paging_each` walks the past events and records each id in a `Set`. Only then does the worker tail, meaning it reads live events as they come. An event whose id was in the history is skipped, and every new id joins the set.

The idle branch exits unless the stop reason is `:requires_action`. With that reason the session is waiting on the worker, so streaming continues.

One duty remains beyond the code shown. Tool calls paused for approval, marked by an `evaluated_permission` of `:ask`, still have to be answered after the reconnect. That covers live calls and also any `ask` in the listed history that has no confirmation and no result. For each one, the worker uses `client.beta.sessions.events.send_` to send an event with `type: "user.tool_confirmation"`, the tool-use event's id as `tool_use_id`, and a `result` of `"allow"` or `"deny"`.